**No error appeared when I saved our EFS storage choice in the Claude Console. Good enough?**

Verify one value before you rely on it. After you save a customer-owned bucket on a workspace under Enterprise Frontier Safeguards (EFS, in beta), go to the **Workspaces** page and open that workspace's side panel. **Case review by** should read **My organization**, which shows that the save worked.

If it reads anything else, open the workspace on the **Data retention** page and click **Save** again. Do this even though you have changed nothing. Should you be unable to save again, or should **Case review by** still not read **My organization**, contact your Anthropic account team before you send real traffic. The value matters because saving turns Anthropic Human Review off, a change that can take up to 2 hours.